**Reference documents behind a tool or skill: rule and two exceptions**

A retrieval tool or skill lets Claude fetch sections of a large reference document on demand, so the document no longer has to sit in every Claude API prompt. Two situations argue against the move. In the first, most calls consult most of the document anyway, and keeping it in the cached prefix is cheap. In the second, the eval shows misses on cases that hinge on rules the model now has to go looking for.